The owner of a ceramics studio wants Claude to help run class sign-ups, but she doesn't want it asking permission at every turn, and she doesn't want it acting publicly without her. She needs to decide where it should stop and ask.

These stopping points are called approval gates, and the skill authoring reference in Anthropic's Small Business plugin says where they belong. A skill gates anything that sends (email, message, invoice, anything a third party sees), spends (orders, payments, ad budget), publishes (posts, listings, public content), deletes or overwrites anything not recoverable, or commits (dates, prices, scope). It does not gate reading, computing, drafting or internal file creation.

For the studio, counting sign-ups and drafting a reminder need no gate. Sending that reminder, ordering clay, posting a class listing and fixing a class date each need one.